**Is the Tree-Structured Planning plugin in the Claude marketplace something Anthropic built itself? I'm new to plugins and assumed so because it's listed on claude.com.**

No. The Tree-Structured Planning plugin appears in the Claude marketplace on claude.com, but its listing names Tree-Structured Planning as the maker. The maker describes it as a "Tree-Structured Planning integration for coding agents," meaning that it connects Tree-Structured Planning, abbreviated TSP, with agents that write code. The marketplace page includes a link to view the plugin's source code, and it points readers to https://treestructuredplanning.com to learn more about TSP.